**Q: Does `replay-theater` replay every edit from my whole Claude Code session?**

Its scope, as described, is narrower than that: the last turn. `replay-theater` is a Claude Code mod, meaning a plugin with a hooks module that can draw its own UI, and it lets you step through the file edits Claude made in the last turn, one diff at a time. If Claude edited several files in response to your most recent message, you can move through those changes diff by diff. The mod lives in the `claude-code/mods/replay-theater/` folder of the anthropics/claude-code-playground repository, where it is shared as-is, and its README explains how it was built.